Code, in Claude Desktop connected to Claude for Government, runs its commands with whatever software is installed on the device. Administrators should make sure that devices used for Code carry the software their users' work requires. Cowork and Advanced file analysis in Chat work differently: their commands run in the app's own virtual machine, and that virtual machine includes Python.